A junior developer's health check keeps reporting that the company's Claude trace export is off, even though data is flowing. His code compares the status in the response to the plain word "enabled", and the comparison never matches.

The cause is the response shape of the Claude API's Retrieve a Telemetry Destination endpoint, `GET /v1/organizations/telemetry_destinations/{destination_id}`, which reads an OpenTelemetry export destination. In the example response, `state` is an object with a `type` field, and so is `workspaces`. The `header_names` field is an array of strings.

```json
"header_names": [
  "string"
],
"state": {
  "type": "enabled"
},
"workspaces": {
  "type": "all"
}
```

His check should compare `state.type` with `"enabled"`, read workspace coverage from `workspaces.type`, and loop over `header_names` as a list.